Infringement-triage, from the ip-legal plugin in Anthropic's claude-for-legal repository, closes each run with recommended next steps. If the user's role is non-lawyer, the non-lawyer gate is included too. An offer to draft follows only when the practice posture supports assertion, and it points to one of two commands, the first for a cease-and-desist and the second for a takedown:

```
/ip-legal:cease-desist
/ip-legal:takedown
```

The skill tells Claude not to draft either document automatically.